To see what Claude wrote to memory, an application can read its own storage directly. Operations of the Claude API's `memory_20250818` tool are executed locally by the application, so the saved files sit wherever the backend put them. In the Claude Cookbook's Python demo, that backend is the notebook's `MemoryToolHandler` class, here in a variable named `memory`, and its `base` attribute points to the directory:

```python
for f in sorted(memory.base.iterdir()):
    content = f.read_text()
    for line in content.split("\n")[:10]:
        print(f" {line}")
```

The loop previews the first ten lines of every saved file.